On the Team plan, switching Claude Tag on or off in Slack channels is normally a single action that covers all connected workspaces together. Apart from some exceptions, a Team admin gets no separate switch for a particular workspace or channel. The one control lives on the Slack page, the organization-wide root of the Claude Tag admin settings. The earlier admin page labels it `Enable Claude Tag on Default Slack`, and the current one labels it `Enable Claude Tag in Slack`.